# Walkthrough: one MCP call with a very large result in Claude Managed Agents

An agent is asked to summarize a long list of issues from an MCP (Model Context Protocol) server. The agent declares the server like this:

```json
{ "type": "url", "name": "linear", "url": "https://mcp.linear.app/mcp" }
```

**Connecting.** The declaration carries no secret. Authentication comes from a vault, the credential store attached to the session through `vault_ids`. The vault holds an MCP credential (type `mcp_oauth` or `static_bearer`) keyed by `mcp_server_url`. Because that key matches the declared URL, the token is injected automatically when the agent connects. Managed Agents offers no other way to authenticate an MCP server.

**Receiving the result.** Suppose the tool returns 180,000 characters. That exceeds the limit of 100,000 characters, so the output is written to a file in the sandbox. What the agent receives is a truncated preview and the file's path. The developer configured nothing to make this happen.

**Getting the rest.** The agent can call the built-in `read` tool on that path to see the complete content.

**Two variations.** Had the result been 60,000 characters long, it would have stayed under the limit and would not have been offloaded. The unit matters when estimating: the count is in characters, and 100,000 of them correspond to only about 25,000 tokens. Had the 180,000 characters come from a `bash` command instead, the outcome would have been the same file, preview and path, since built-in agent tools and MCP tools share the rule.